Lucía registered a database tool server for herself in Claude Code, and it works in her terminal. Her SDK script, which loads only the repository's settings, cannot see it. She assumes the script skips her global configuration file.

The Claude Agent SDK does read the global `~/.claude.json` config, with any `settingSources` value (`setting_sources` in Python). Loading the MCP servers stored in that file is what depends on the option. User-scope servers need the `"user"` source, and local-scope servers need the `"local"` source. For a user-scope server, Lucía changes her Python options to:

```python
options=ClaudeAgentOptions(
    setting_sources=["user", "project"],
    allowed_tools=["Read", "Edit", "Bash"],
)
```

Should she want the script to stop using the config in her home directory, an empty source list is not enough. She relocates the config by setting `CLAUDE_CONFIG_DIR` in `env`.